Does an MCP server's credential go in the agent definition? In Claude Managed Agents (beta header `managed-agents-2026-04-01`) it does not, since a vault is the place for credentials. The agent records the server's type, name and URL, with no auth. Those values form one object, which you place in the top-level `mcp_servers` array when calling `POST /v1/agents`.

```json
"mcp_servers": [
  { "type": "url", "name": "my-tools", "url": "https://my-mcp-server.example.com/sse" }
]
```